**Is `anthropic-version` mandatory on `GET /v1/organizations/users/{user_id}`?**

*Reviewing a script. Required header or not?*

It is optional. On the Claude API's Get User endpoint, which retrieves an organization member by user ID, `anthropic-version` is defined as an optional string header. The `user_id` in the path is what identifies the member. Anthropic's own example request for this endpoint does send the header, with the value `2026-10-21`:

```bash
curl https://api.anthropic.com/v1/organizations/users/$USER_ID \
    -H 'anthropic-version: 2026-10-21' \
    -H "Authorization: Bearer $ANTHROPIC_API_KEY"
```

So a script that includes `anthropic-version: 2026-10-21` matches that example, and a script that leaves the header out is omitting something Get User marks as optional.